A passing `curl -I https://api.anthropic.com` test next to a `Connection refused` error in Claude Code can mean the two are contacting different hosts. Claude Code may be aimed at a local proxy or gateway you once used and that is no longer running. The setting responsible is `ANTHROPIC_BASE_URL`, which replaces `api.anthropic.com` as the destination for model requests. It can live in a shell profile or in a settings file's `env` block. Running `echo $ANTHROPIC_BASE_URL`, or `echo $env:ANTHROPIC_BASE_URL` in PowerShell, shows the shell's value. After removing the old address, open a fresh terminal and start Claude Code there.